Four decisions define an agent on Claude Managed Agents, Anthropic's hosted agent service: which tools it has, which skills it has, which model it uses, and what its system prompt says. A developer does not have to restate these for every run, because they are recorded together in one object that can be reused and that is versioned. This object is the agent config.